Felix is designing a helper for anthropic-sdk-typescript that tracks jobs in several states. His sketch keeps one map per state, has a list of allowed values with a separately written type, and mixes two naming styles in its options.

The style notes in the repository's CLAUDE.md change all three choices. A state that has several cases is modeled as one discriminated union, a union whose cases are told apart by a shared field, not as parallel maps.

Types are derived from a single constant so the list and the type can't drift apart:

```ts
(typeof X)[number]
```

Here `X` stands for the constant that holds the list.

Naming depends on where a value goes. Options that stay in JavaScript are camelCase. Anything sent to the API as-is keeps its snake_case wire name, as `max_tokens` does in a `client.messages.create` call.